**Help desk script: Claude Enterprise chat and voice mode stop working**

This script is for support staff at an organization that has added a customer-managed encryption key (CMEK) to Claude Enterprise. The key lives in the organization's own key management service (KMS), and it protects data written after it took effect. The script covers the case in which Anthropic can't reach that key, for example during a KMS outage.

**Caller:** "My chat messages won't go through."
**Agent:** "Our key service is having an outage, so Anthropic can't reach our encryption key. A chat message stores data under that key, and those requests fail until the key is reachable again."

**Caller:** "Can I switch to voice mode?"
**Agent:** "That won't help. Voice mode messages store data under the same key and are affected in the same way."

**Caller:** "The outage notice went out forty minutes ago, and Claude worked for my teammate just now."
**Agent:** "Requests might still succeed for up to 1 hour after Anthropic loses contact with the key. Your teammate should expect failures once that hour has passed."

**Caller:** "Can an admin take the key off until this is fixed?"
**Agent:** "No. Adding the key to the organization was permanent, and it can't be removed or replaced."

**Caller:** "Could we point Claude at a backup key?"
**Agent:** "Claude Enterprise has no way to change keys or stop using CMEK within the organization. Claude Platform customers can create a new workspace with a different key or no key and move traffic there, but that option doesn't exist for us."

Send these tickets to the team that runs the KMS.